**Q: What signature does a tool permission callback need in the Python Agent SDK?**

It has to match `CanUseTool`, the Python Agent SDK's type alias for tool permission callbacks:

```python
CanUseTool = Callable[
    [str, dict[str, Any], ToolPermissionContext], Awaitable[PermissionResult]
]
```

The three arguments are `tool_name` (the name of the tool being called), `input_data` (the tool's input parameters) and `context` (a `ToolPermissionContext` with additional information). The return value is awaitable, so an `async def` function fits. It resolves to a `PermissionResult`, which is the union `PermissionResultAllow | PermissionResultDeny`.

```python
async def can_use_tool(tool_name, input_data, context):
    if tool_name == "Read":
        return PermissionResultAllow()
    return PermissionResultDeny(message="Not approved by this app")
```

The SDK calls this function only when permission evaluation resolves to a prompt.